**`"attribution": false` in Claude Code settings**

`"attribution": false` is a `settings.json` value that hides all commit and pull request (PR) attribution. Claude Code 2.1.281 added it on September 23, 2026.

```json
{
  "attribution": false
}
```

There is a compatibility risk: older Claude Code CLI versions skip a settings file that holds this value. For files shared across versions, keep the object form of `attribution` instead.